Ines built a Claude Code mod that tallies how many subagents a session launches, and since an update the total runs higher than the number she sees created. Her counter goes up on every `agent.spawn` event.

From Claude Code v2.1.299, an `agent.spawn` hook runs not only before a start but also when a subagent that finished or stopped is about to run again, for example when Claude sends it a message with the `SendMessage` tool. Her mod is counting those subagents a second time.

Resumed runs are easy to recognize: on such an event, `e.resume` is `{ agentId }`. Ines counts only the events where it isn't set:

```js
if (!e.resume) {
  count += 1;
}
```

Before v2.1.299 the hook didn't run on a resume, which is why the old tally looked right.